**Why `POST` can fail in an environment that allows everything**

An admin may see Claude's `POST` to `example.com` blocked during a Slack channel task although the environment's network access is fully open. This happens when `example.com` has been allowed for `GET` only: for requests that Agent Proxy receives for that domain, the environment's setting stops counting. The same restriction placed on a `*` entry would not displace the environment's network access. The cause in Claude Tag is a domain entry limited by method or path.